**Q: If a siege run proves its goal and then goes after something bigger, will I hear about it, and can I get at the result it already proved?**

On both counts, yes. The siege skill in the math-proof plugin for Claude Code lets its judge raise the goal to a more significant statement once the current goal is proved. When the judge does that, the skill instructs the orchestrating session, meaning the Claude session that runs the protocol, to tell the user and to copy the proved result to `DIR/result-so-far.md`. Here DIR is the run directory, which defaults to `./math-proof-run` under the current directory unless you pass `DIR=` when invoking `/math-proof:siege`.